**Q: We wrote a few skills for Claude Code, and I'm curious whether people run them by hand or Claude picks them up itself. Is that visible anywhere?**

Yes, in the OpenTelemetry event `claude_code.skill_activated`. Claude Code logs it whenever a skill is invoked, both when Claude calls it through the Skill tool and when a user runs it as a `/` command. Group by `invocation_trigger`, which is `"user-slash"`, `"claude-proactive"`, or `"nested-skill"`, to see how each activation began. `skill.source` tells you where the skill was loaded from, with values such as `"bundled"`, `"userSettings"`, `"projectSettings"` and `"plugin"`. One more attribute, `skill.kind`, equals `"workflow"` for a workflow skill and is missing from the event for every other skill.